Model IDs for Claude Opus 5.5 come in three forms, depending on the platform. The plain form, `claude-opus-5-5`, applies on the Claude API, Microsoft Foundry, Claude Platform on AWS, and Claude Models on Google Cloud in both the Google managed and Anthropic managed offerings. Amazon Bedrock uses `anthropic.claude-opus-5-5`. Amazon Bedrock (bedrock-runtime) uses `global.anthropic.claude-opus-5-5`.